**Entering text versus pressing keys in browser use**

Writing words into the focused field and pressing a shortcut are different actions in the Claude API's browser use toolset (`browser_toolset_20260801`), although both use a parameter named `text`. A literal string typed wherever focus sits belongs to the `type` member. Key presses come in three forms: one key such as `"Enter"`, a chord whose parts are joined by `+` such as `"ctrl+a"`, and a sequence separated by spaces such as `"Backspace Backspace"`. These belong to the `key` member, which presses once by default and up to 100 times through `repeat`.